The Claude API and Claude Models on Google Cloud (Anthropic managed) share one model list for Enterprise Frontier Safeguards (EFS) for customer traffic, the feature through which a company offers EFS to customers it serves with Claude. That list holds 16 models, all in beta on the Messages API. It covers four families: three Fable models, seven Opus models, four Sonnet models and two Haiku models.